`GroupByKey` is the main discovery query of tres-rollup-rules, a skill in the TRES Finance plugin for Claude Code that proposes rules consolidating repetitive sub-transactions.

```graphql
query GroupByKey($ts_Gte: DateTime, $ts_Lte: DateTime) {
  subTransaction(
    timestamp_Gte: $ts_Gte, timestamp_Lte: $ts_Lte,
    excludeRollups: true,
    groupBy: ["belongs_to", "asset", "platform", "balance_factor"],
    aggregations: [
      { field: id, function: COUNT, alias: "count" },
      { field: fiatValue, function: AVG, alias: "avgFiat" }
    ]
  ) {
    groupedAggregations { groupKey results { alias value } }
  }
}
```

Each `groupKey` holds the wallet id (used as `internalAccountId`), the asset key (used as `assetId`), the platform and the balanceFactor. Those are exactly the four fields a rule needs, so names and symbols never have to be guessed.